**`SDKTaskNotificationMessage`: what it reports**

`SDKTaskNotificationMessage` is the TypeScript Agent SDK message that tells an app a background task has ended. It's identified by `type: "system"` and `subtype: "task_notification"`. Its `status` field records how the task ended: `"completed"`, `"failed"` or `"stopped"`. Background tasks include Bash commands started with `run_in_background`, Monitor watches, and background subagents.

```typescript
function isDone(message: SDKTaskNotificationMessage) {
  // status: "completed" | "failed" | "stopped"
  return message.status === "completed";
}
```